A team lead drags the mouse over a Claude Code side answer and pastes it into a pull request description. The lines break in odd places, and he fixes them by hand every time.

Mouse selection captures the hard-wrapped terminal rendering rather than the source text. In the overlay that shows an answer to `/btw`, the command for side questions kept out of the conversation history, pressing `c` copies the answer to the clipboard as raw Markdown. Once the answer appears, these keys work:

| Key | Action |
| :- | :- |
| `c` | Copy the answer as raw Markdown |
| `Up` / `Down` | Scroll the answer |
| `x` | Clear the list of earlier `/btw` exchanges shown above the current answer |
| `Space`, `Enter`, `Escape` | Dismiss the answer and return to the prompt |

He should press `c` before dismissing the overlay.